**Which tools come with the Square plugin for Claude?**

Three tools are listed for the Square plugin in the Claude marketplace. Their exact names, in the order the listing gives them, are:

- `get_service_info`
- `get_type_info`
- `make_api_request`

All three names are lowercase with underscores between the words, two starting with `get_` and one with `make_`. These three tools are listed beneath the description of the Square plugin, which the marketplace summarizes as a way to search and manage transaction, merchant, and payment data through Claude.